**Worked example: following the 4.6 models across three products**

Priya has the Pro plan, one of Claude's paid plans alongside Max, Ultra, Team and Enterprise. She likes Claude Opus 4.6 and Claude Sonnet 4.6 and wants to know where about 400K tokens of material would fit within the context window, the token capacity of a conversation.

**Chat.** Both models have 500K tokens when she chats with Claude, the same size as Claude Fable 5, Claude Opus 4.8 and Claude Opus 4.7. Her 400K tokens are under that figure.

**Claude Cowork.** Here Claude Opus 4.6 and Claude Sonnet 4.6 have only 200K tokens, as does Haiku 4.5, so her material is twice the window. Claude Haiku 5.5, which has 500K tokens in Cowork, would have a window larger than her 400K.

**Claude Code.** Each model can reach 1M tokens if she selects its 1M identifier with the `/model` command:

```
claude-opus-4-6[1m]
claude-sonnet-4-6[1m]
```

Because Priya is on Pro, she has to enable usage credits before she can access the 1M window of Claude Opus 4.6. She needs usage credits for the 1M window of Claude Sonnet 4.6 too. That second requirement is not specific to Pro: it covers the paid plans, with usage-based Enterprise plans as the exception.

| Product | Claude Opus 4.6 | Claude Sonnet 4.6 |
| --- | --- | --- |
| Chat | 500K | 500K |
| Claude Code | 1M with `[1m]` selected | 1M with `[1m]` selected |
| Claude Cowork | 200K | 200K |